A bike-share operator has merged two support teams, and a developer wants the existing Terraform block to point at the combined Slack channel. Editing the IDs looks like a harmless one-line change.

In Claude Tag (beta, Claude Enterprise organizations only), the `slack` argument of `anthropic_beta_claude_tag_slack_channel` holds Slack's workspace and channel IDs, and changing it replaces the resource. Both channels are affected.

The old channel is removed from Claude Tag, and that can't be undone.

The new channel, if it is already set up, is treated like any first apply: Terraform clears whichever of `enabled`, `instructions`, `model`, `environment_id` and `guest_policy` the block leaves out. The plan warns that settings get cleared but doesn't list the stored values. Before applying, the developer should declare in `settings` every value the combined channel needs to keep. While `deletion_protection` is `true`, the plan for this change fails.